**`deny` judgement under the `auto` permission policy**

A `deny` judgement under `auto`, the Claude Managed Agents (beta) policy in which the server judges each tool invocation individually, has two possible grounds. With `reason_code` "high_risk", the server judged the invocation high-risk. With "indeterminate", it reached no judgement and did not hold the call for client approval, for example because the organization is out of credits or has reached a spend limit. The call is not executed, and an error tool result is appended in its place.

```json
{
  "evaluation": {
    "type": "auto",
    "evaluated_permission": {"type": "deny", "reason_code": "high_risk"}
  }
}
```